**Q: With group mappings in Claude Enterprise, one of our people is in an IdP group mapped to User and another mapped to Custom. Which one wins?**

"Custom" takes precedence. When a member belongs to identity provider (IdP) groups across both mappings, they are treated as a "Custom" member.

The two mappings draw permissions from different places. Members in IdP groups mapped to "Custom" follow the permissions of the custom roles assigned to their groups in Claude. Members in IdP groups mapped to User follow the organization-level capability settings. Your colleague therefore gets what their custom roles grant, not the organization-level defaults that User members follow. Make sure they are in at least one group assigned to a custom role, since members migrated without that coverage lose access to all governed features.